Ravi is a QA engineer who runs Claude Code with the Bash sandbox, which isolates shell commands on macOS, Linux and WSL2. He wants to decide whether his SSH and AWS folders are visible to those commands. His lab also has a test service that speaks only plain HTTP, on a network he trusts, and it needs a credential that he has masked.

`sandbox.credentials.preset` chooses whether the sandbox hides common credential locations such as `~/.ssh` and `~/.aws`. `sandbox.credentials.allowPlaintextInject` lets masked credentials reach plain HTTP services, and it is meant for trusted test networks.

Both keys can be set only in user settings (`~/.claude/settings.json`) or managed settings, which the organization deploys. Ravi can't put them in `.claude/settings.json` or `.claude/settings.local.json`.